**A nightly agent job with consumption monitoring on Bedrock**

Consider a team that wants an agent session to begin every night and wants to watch how much each run consumes. With the Claude Managed Agents beta on Amazon Bedrock, neither scheduled deployments nor session budgets can do this, since both features are unavailable. The team's own application handles the monitoring by tracking each session's `usage` field (C# and Go: `Usage`). The nightly start comes from an AWS service, Amazon EventBridge Scheduler.